Five values from a Slack app registration sit in a config file at a podcast-production startup: a token URL, a client ID, permission scopes, a renewal token and a client secret. The Go developer needs to know where each belongs when storing the login for a Claude Managed Agents agent.

All five go under the `Refresh` field of the MCP OAuth credential that `client.Beta.Vaults.Credentials.New` (beta) adds to a vault, the store for MCP server credentials:

```go
Refresh: anthropic.BetaManagedAgentsMCPOAuthRefreshParams{
    TokenEndpoint: "https://slack.com/api/oauth.v2.access",
    ClientID:      "1234567890.0987654321",
    Scope:         anthropic.String("channels:read chat:write"),
    RefreshToken:  "xoxe-1-...",
    TokenEndpointAuth: anthropic.BetaManagedAgentsMCPOAuthRefreshParamsTokenEndpointAuthUnion{
        OfClientSecretPost: &anthropic.BetaManagedAgentsTokenEndpointAuthPostParam{
            ClientSecret: "abc123...",
        },
    },
},
```

`TokenEndpoint`, `ClientID` and `RefreshToken` are plain strings, while `Scope` needs `anthropic.String`. The secret is the value that is easiest to misplace: it is nested inside `TokenEndpointAuth`, in the `OfClientSecretPost` variant, as `ClientSecret`.